Crop advisers at a farming cooperative receive season plans that Claude writes through Amazon Bedrock (`bedrock-runtime`). The longest plans end abruptly. The developer wants the background job to pick them up where they stopped and wonders whether that forces a rewrite to streaming.

Resumable Messages, in beta on Amazon Bedrock, fits this job: a stopped response can carry a resumption token, and a later request sends that token to continue the turn. Streaming is optional. The choice that matters on `bedrock-runtime` is the API operation. InvokeModel supports Resumable Messages both with streaming and without it, while the Converse API has no support for the feature. The job can stay non-streaming as long as it calls InvokeModel and sends the `resumption-2026-10-08` beta header. AWS GovCloud is excluded, so a deployment there can't use Resumable Messages.